Who should a developer ask about a particular Claude model when the company reaches Claude through its Google Cloud project? On Claude Models on Google Cloud (Anthropic managed), Google Cloud looks after access and billing, and Anthropic runs the API that serves the models. A question about a model concerns Claude itself, so it goes to Anthropic Support. Instructions for getting in touch are at https://support.claude.com/en/articles/9015913-how-to-get-support.